With Claude Platform on AWS, keep-tail compaction (a summary of older turns followed by recent turns sent verbatim) is a Messages API beta. Three Fable models are supported: Claude Fable 5.2, 5.1 and 5. Six Opus models are supported: Claude Opus 5.6, 5.5, 5, 4.8, 4.7 and 4.6. Sonnet support covers Claude Sonnet 5.6, 5.5, 5 and 4.6, and Claude Haiku 5.5 completes the set. No Claude Mythos model is listed for the feature on this platform.